How small can a first agent be in Claude Managed Agents? The minimal example for the `managed-agents-2026-04-01` beta has no system prompt and no custom tools. It gives the agent a label ("Coding Assistant"), picks a model (`claude-opus-5-6`) and supplies one toolset. On `POST /v1/agents` these become the fields `name`, `model` and `tools`, and the single entry in the `tools` array is the agent toolset, `agent_toolset_20260401`.

```json
"tools": [
  {
    "type": "agent_toolset_20260401",
    "default_config": { "permission_policy": { "type": "auto" } },
    "configs": [
      { "name": "web_fetch", "enabled": false },
      { "name": "web_search", "enabled": false }
    ]
  }
]
```